**Getting flicker-free rendering mid-conversation**

Switching Claude Code to flicker-free rendering without leaving the current conversation became possible in version 2.1.110 (April 15, 2026) by typing `/tui fullscreen`. A matching setting named `tui` shipped alongside the command. For users who did not want the conversation scrolling by itself while in fullscreen mode, the same update supplied a config option to turn that off, called `autoScrollEnabled`.